**Q: I'm using Anthropic's TypeScript SDK and can't find `client.beta.eligibilityLists`. Where are the eligibility list calls?**

They are nested one level deeper, under the beta user profiles resource: `client.beta.userProfiles.eligibilityLists`. Two methods there read list records. `retrieve(eligibilityListID, { ...params })` fetches one list with GET /v1/user_profiles/eligibility_lists/{eligibility_list_id} and returns a `BetaEligibilityList`. `list({ ...params })` calls GET /v1/user_profiles/eligibility_lists and returns a `BetaEligibilityListsPageCursor`.

```ts
const one = await client.beta.userProfiles.eligibilityLists.retrieve(eligibilityListID, { ...params });
const page = await client.beta.userProfiles.eligibilityLists.list({ ...params });
```

Although the methods sit under `userProfiles`, neither path contains a user profile ID. `retrieve` is given the ID of the eligibility list, and `list` has no ID argument.